**Getting a minimal MCP server running over stdio**

A small MCP (Model Context Protocol) server that communicates over standard input and output takes two pieces in TypeScript SDK v2. One is a function that builds the server, attaches its tools and returns the instance. The other is a call that accepts that function itself as its argument. In Anthropic's mcp-builder guide for SDK v2, these are `createServer()`, using `McpServer` from `@modelcontextprotocol/server`, and `serveStdio` from `@modelcontextprotocol/server/stdio`.

```typescript
import { McpServer } from "@modelcontextprotocol/server";
import { serveStdio } from "@modelcontextprotocol/server/stdio";
import * as z from "zod/v4";

function createServer(): McpServer {
  const server = new McpServer({ name: "example-mcp-server", version: "1.0.0" });
  server.registerTool(
    "example_greet",
    {
      description: "Greet someone by name",
      inputSchema: z.object({ name: z.string() })
    },
    async ({ name }) => ({ content: [{ type: "text", text: `Hello, ${name}!` }] })
  );
  return server;
}

serveStdio(createServer);
```